The owner of a small pottery studio edits his own website. He has an API key for Zoom Virtual Agent and cannot tell where it belongs or which file the page should load.

The Campaign-First Pattern in the Zoom plugin's Virtual Agent web examples (a partner-built Claude plugin in anthropics/knowledge-work-plugins) puts both into a single script tag. The `src` attribute points to the web SDK file, `zcc-sdk.js`, and the key travels on the same tag in an attribute named `data-apikey`:

```html
<script data-apikey="YOUR_API_KEY" src="https://us01ccistatic.zoom.us/us01cci/web-sdk/zcc-sdk.js"></script>
```

`YOUR_API_KEY` is a placeholder, so he swaps in his real key and leaves the rest of the line as written. In the example this tag comes first, and a second script block follows it with the code that waits for the SDK's `zoomCampaignSdk:ready` event.